**Decision guide: latency pressure or a latency budget for a Claude agent team**

The Claude Cookbook notebook "Multi-agent teams under latency pressure and budgets" (September 18, 2026) offers two ways to make time matter to a lead agent and its helpers, both implemented in Python with the Messages API. They are separate arms of `run_team`, and asking for both raises an error. The default model is `claude-fable-5-1`; the approach has not been fully tested on Claude Opus 5 and earlier models, so the effect may vary there.

**Choose pressure when you want the team to work faster and have no target time.** One sentence, `TIME_MATTERS`, is appended to the lead's task and to every helper's task:

```python
time_matters = TIME_MATTERS if latency_pressure else ""
```

The lead receives `question + time_matters`. The notebook's smoke test runs this arm:

```python
result = await run_team(QUESTION, latency_pressure=True)
```

**Choose a budget when you want the team to pace itself against a number of seconds.** No words are added to any prompt. `TeamClock`, the shared timer, already carries the budget, so only the clock line changes, for example to `[elapsed 252s / 600s]`. To try this arm in the smoke test, substitute:

```python
result = await run_team(QUESTION, latency_budget_seconds=60)
```

**What both arms share.** The `create_subagents` handler gives each helper the lead's own `clock` object and `show_clock` value. A late-starting helper begins at the team's elapsed time instead of 0s, and under a budget the whole team reads one budget.

**How to judge the outcome.** `show_timeline(result)` prints when the lead spawned helpers, when each one reported and when the lead answered. For a budget run, the final entry also states how many seconds inside or past the budget the answer arrived. A pressure run has no budget, so that comparison is absent.